**If users just open fresh chats, does the problem go away?**

*Old Claude Sonnet 5.6 conversations on the Claude API fail with "bound to a different conversation". I figured we'd let them age out and leave the code alone.*

Fresh chats can fail the same way. The 400 comes from preserved thinking's prefix check, which rejects a thinking block when content before it changed after Claude produced it. As long as your code keeps making that change, new conversations are exposed too.

The durable fix is an append-only integration: leave earlier content as it was sent, and when something needs updating, send the update at the end. Find the change first, since the error can name it, then stop making it. Conversations already running should keep receiving the `system` and `tools` from their last successful request.